**Q: I've always budgeted multi-turn chats as if old thinking were free, since the API removes it from earlier turns. Still true on Claude Opus 5.6?**

That describes Claude Opus 4.1, which strips thinking blocks from earlier turns. Claude Opus 5.6 behaves differently: those blocks, which hold the reasoning from previous responses, remain in context, and they count as input tokens.

If your estimates were built on Claude Opus 4.1, add earlier thinking to the input count for each later turn. This can affect your application even when every request succeeds. A separate rule covers model switches: a thinking block that the current model can't read is dropped by the API and isn't billed.